So that a user can see afterward which tools a research turn called, and that the brief is finished, each turn ends with two items. First is a record of the tool calls, sent as a fenced `tools` code-block message and displayed as a collapsible list; replaying a conversation rebuilds it from the session's event log. Second is a "Brief ready" card written in Chat SDK JSX, whose web fallback appears as a styled card on the page. In the Chat SDK × Claude Managed Agents quickstart, these live in `toolsFence` (`src/brief.ts`) and `src/card.tsx`.